Marek leaves Claude Code working on a data migration, goes to lunch, and returns to a line reading "Cooked for 1m 6s · done 6:05 PM". He wonders what the time refers to, and he would like it shown in the zone his colleagues use.

This is Claude Code's turn duration message, printed after each response. The first part gives how long the turn took, and the clock after "done" shows when the turn finished. Two other settings govern that clock: `timeFormat` controls its format, and `timeZone` controls its zone, so `timeZone` is the key Marek needs to change.

The message itself depends on `showTurnDuration`, which defaults to `true` and appears in `/config` as **Show turn duration**. Setting it to `false` hides the message.